On Tuesday, an Owner at an architecture firm on a Claude Enterprise plan switched on web and phone access for delegated tasks. Most staff got it, but the finance team reported no change. The one difference: finance had been moved to a role that the firm defined itself.

The setting involved is "Cowork in the cloud". On Enterprise plans it makes Claude Cowork, Claude's product for multi-step knowledge work, available on the web and mobile, and it is off by default. Turning it on covers users on a built-in role. Users on a custom role need one more thing, the Cowork in the cloud capability. For the finance team both conditions must hold: the Owner keeps the organization setting on, and the team's custom role carries the Cowork in the cloud capability.